**Where to ask before starting an MCP working group**

Two places on Discord suit someone who wants backing for a new Model Context Protocol (MCP) working group: whichever channel is closest to the topic, or `#wg-ig-group-creation`. The thing to request there is sponsorship. A working group, meaning a group that builds a concrete solution, needs it, and so do the Leads who will run the group. The charter is submitted only after the proposal is sponsored.